**Can I tell which customers have their own token by checking whether the code exchange response includes `access_token`?**

No, that check gives false positives. In Linked billing, the beta Claude Platform feature where customers pay for Claude usage through their own Claude organization, the code exchange returns an `access_token` even when the customer approved just the deprecated scope `org:billing_attribution`. That value is not a customer's own access token, and you must not use it as one.

Go by the scope the customer approved. If it was only `org:billing_attribution`, bill the customer as your app's operator service account, the identity your back end uses. A token of their own requires approving again with `billing:attribution offline_access`, once the app has both turned on and has a default workspace.